**Q: I'm new to this notebook. Does it pay to recompile the policies every time I re-run it?**

It doesn't recompile the additional domains once they are cached. The notebook for the Claude Cookbook guide "Content policy enforcement with Claude" stores compiled rulesets as `evaluation/compiled/<name>.json`. Its Python helper, with `CACHE` set to `pathlib.Path("evaluation/compiled")`, checks there first:

```python
def rules_for(name, dom):
    if name == "ad_creatives":
        return golden
    cache = CACHE / f"{name}.json"
    if cache.exists():
        return json.loads(cache.read_text())
    doc, attempts_ = compile_policies(dom["policies"], dom["schema"], dom["context"])
    cache.write_text(json.dumps(doc, indent=2))
    return doc
```

`compile_policies` runs only when no cached file exists for that domain. The exception is `ad_creatives`, which skips the cache and uses `golden`, the hand-written ruleset that keeps results reproducible from run to run.